**How auto-fix handles a clear fix**

Auto-fix in Claude Code delivers GitHub events for a pull request to Claude, including new review comments and CI check failures. Claude investigates each event and decides how to proceed. A clear fix has two conditions: Claude is confident in it, and it doesn't conflict with earlier instructions. When both hold, Claude makes the change, pushes it, and explains in the session what was done.